**OpenSTAAD MCP Server**

The OpenSTAAD MCP Server is an MCP (Model Context Protocol) server for Bentley STAAD.Pro. It is made by Bentley Systems Inc., and it reaches STAAD.Pro through the OpenSTAAD API. The server is listed as a plugin in the Claude marketplace, where its page offers an "Add to Claude" option. The listing's one-line description reads "MCP server for Bentley STAAD.Pro via the OpenSTAAD API".